The `rbac_group_ids` list on a Claude Enterprise invite holds group IDs, each beginning with `rbac_group_`. It is optional in the Admin API request `POST /v1/organizations/invites`, and the groups are assigned when the person accepts. A non-empty list requires `write:rbac_groups` on the key in addition to `write:members`, since joining a group can grant the permissions attached to its roles. In the Python SDK:

```python
import anthropic

client = anthropic.Anthropic()

invite = client.organization.invites.create(
    email="analyst@example.com",
    role="user",
    rbac_group_ids=["rbac_group_01UvWxYzAbCdEfGhIjKlMn"],
)
```